**Q: Finished the Ship Your First Managed Agent workshop. My understanding is that Claude Code isn't meant to delete my cloud resources with its own API calls. Correct?**

Correct. The workshop's CLAUDE.md tells Claude Code not to delete or archive anything through the API itself. A provided script handles removal safely:

```
python cleanup.py
```

That script, `cleanup.py`, is one of the workshop's fixed files, so Claude Code is also told to leave its contents alone.

A second safety rule in the same file concerns the API key. Claude Code must never print, log or paste the key, and must never put it in a prompt, an event or a resource. Both rules come from `ship-your-first-managed-agent/CLAUDE.md` in the anthropics/cwc-workshops repository, a workshop that teaches Claude Managed Agents.